`SystemPromptCustom` expresses a custom system prompt in object form in the Python Agent SDK, and it requires `claude-agent-sdk` v0.2.153 or later. It is equivalent to passing a string as `system_prompt`, except that it can also set `snapshot`; `False` there rebuilds the prompt on every request. `type` must be `"custom"`, and `prompt`, also required, holds the text. Because `prompt` reaches the Claude Code CLI as a command-line argument, command-line length limits apply.

```python
class SystemPromptCustom(TypedDict):
    type: Literal["custom"]
    prompt: str
    snapshot: NotRequired[bool]
```